A data engineer has a Claude Code session migrating pipeline code inside an isolated copy of the repository. He wants to branch the conversation and try a second approach, and he needs to know where the new session will land and whether the first attempt's files are at risk.

The flag for this is `--fork-session`. The isolated copy is a worktree, a separate working directory with its own files and branch. When you fork a worktree session, the forked session starts in the directory you launched Claude from, and Claude Code leaves the original session's worktree untouched. If he launches from the main checkout, the fork begins in the main checkout rather than in the worktree, so he picks his launch directory deliberately before forking.